**Email recipients** is the Claude Console setting that a self-set monthly spend limit on Claude Platform on AWS depends on: a limit requires one recipient at minimum. An address added under **Organization limit** satisfies the requirement for organization limits and workspace limits alike. When you only need a workspace limit, a recipient entered under **Workspace limits** suffices. Claude Platform on AWS doesn't offer role-based recipients such as all admins.